Local file access, browser use and computer use all reach a user's machine directly, which is why they still depend on a desktop app. That local bridge for files and screen is one half of the surface a security team has to consider. The other half is the environment, which may be remote, where orchestration, calls to MCP connectors and outbound network requests are handled. Together the two halves make up the full system surface of Claude Cowork, according to Jason Clinton's CISO's guide to agentic AI.